A manager at a translation agency works with colleagues spread across several countries. While evaluating a project add-on for Claude, she checks two things: whether it has any tools about people, such as finding a colleague or getting a time zone, and whether it touches workflows.

The tool list of the xTiles plugin in the Claude marketplace includes both groups. There are three user tools: `xtiles_get_current_user`, `xtiles_get_user_timezone` and `xtiles_search_users`. By name, they concern the current user, a user's time zone and a search for users.

Workflows have two tools, `xtiles_list_workflows` and `xtiles_get_workflow`, whose names point to listing workflows and getting a single one. These five belong to the 24 tools on the xTiles listing at claude.com/marketplace/plugins/xtiles, where the "Add to Claude" link installs the plugin.